**Interview question with a model answer: server-side compaction and preserved thinking**

*Question.* A contract-drafting agent runs on Claude Fable 5.2, which has preserved thinking: the Claude API verifies replayed `thinking` blocks against the `system` prompt, `tools` and earlier messages. Sessions outgrow the budget. How would you shorten them, and what would you watch for?

*Answer.* I would start on the server, with compaction or context editing, because those are the preferred tools for these models. With threshold compaction, the check on `messages` restarts at the compaction block. The `system` prompt and `tools` get no such reset, so I would hold them steady.

Next I would ask whether we need our own summarization prompt. The `instructions` parameter accepts one, with a trade-off: on a preserved-thinking model, threshold compaction with custom `instructions` writes its summary without the earlier thinking. The summarizer in on-demand compaction always reads that thinking.

Then comes the summarizing model. Threshold compaction uses whichever model the request names. An on-demand compaction request can name a different supported model, but the thinking in turns we keep stays valid only if every compaction request since it was produced ran on a model with preserved thinking. A single compaction on a model without it breaks that condition.

On-demand compaction is the beta `compact-2026-09-04`. It provides an append-only form of background compaction and keep-tail compaction. I would not commit to it before reading the Compaction and preserved thinking page, which lists its models and platforms.

*What the interviewer listens for.* Strong candidates mention that `system` and `tools` stay checked, and that availability of the beta must be confirmed.